When different groups in an Enterprise organization should run Claude Code under different server-managed settings, one configuration shared by the whole organization no longer has to cover them all. Owners on Enterprise plans can now assign a separate configuration to each group of members. The feature that allows this is called group-based Claude Code settings.